Three places in a thru-hiking planner on `claude-fable-5-2` send `prefix_mismatch_behavior: "drop_block"`, the Claude API beta setting (header `anthropic-beta: thinking-binding-controls-2026-08-01`) that discards thinking blocks failing preserved thinking's prefix check. The developer is deciding which uses to keep.

The first covers existing trip chats holding an edit from a bug now being fixed. That use fits. The second follows the app's own summary of early trail days, a planned drop, and it fits too. The third silences errors from code that rewrites the gear list in an old message again and again. That one should go: the setting isn't meant to hide a change the code keeps making, and dropping can cost more and affect quality and latency. The new gear list belongs in an update at the end.

For any conversation, the app can stop sending the setting once the invalid blocks are out of its history.